A wind farm's maintenance planner starts a turbine vibration analysis, keeps chatting, and receives a conversation summary midway. The backend discards the older turns. When the analysis is delivered, the Claude Messages API answers with a 400 error.

The analysis is an async tool call, and the summary came from threshold compaction (`compact_20260112`). A call counts as still running at a `compaction` block when its latest result before the block looks like this:

```json
{ "type": "tool_result", "tool_use_id": "toolu_01", "status": "running", "content": "Analysis started" }
```

In that case the messages before the block have to stay, even after the call ends. With them in place, the call accepts its later results as usual, whether or not the block holds a summary. Without them, any request that carries a later result of the call returns a 400 error. The backend now checks for running calls before trimming.